`tool_use` and `tool_result` blocks are how the Compliance API's chat endpoints, for Claude Enterprise, show Claude's work in a cloud session. Chats in the unified Claude experience are returned like any other chat, so one that continues in a session in the cloud comes back as a single chat. Within each message's `content`, a `tool_use` block gives the tool's `name` and `input`. A `tool_result` block gives the output, matched by `tool_use_id`, and can also hold connector text kept in a file. Some documented exceptions limit what chat messages return.